A platform engineer wants to time every action of a desktop agent, and he has started pasting the same stopwatch lines into each mouse and keyboard method.

One hook replaces that copying in the beta computer toolset of the Anthropic TypeScript SDK (`computer_toolset_20260801`). In his `BetaAbstractComputerToolset20260801` subclass, he overrides `execute(ctx, name, input)`, starts the timer, calls `super.execute(...)` and stops the timer afterwards. That runs his code around every call. A driver that only relays actions can skip `super` and forward every call to a remote desktop.

Two cautions apply. `execute` runs after `confirm`, the approval callback, so nothing checks an input that he changes there. Overriding `execute` also marks every tool as served, so the model is offered all of them, and he turns off the ones he doesn't serve with the `configs` option.